A front-end student, Sofia, built a page whose preview and generated text drift apart because each control stores its own value. She wants a structure that keeps the two in agreement.

The playground skill in Anthropic's claude-plugins-official repository uses a state management pattern for its playgrounds, which are single HTML files with controls, a live preview and a copyable prompt. It keeps a single `state` object. Every control writes to it, and every render reads from it.

```javascript
const state = { /* all configurable values */ };

function updateAll() {
  renderPreview(); // update the visual
  updatePrompt();  // rebuild the prompt text
}
// Every control calls updateAll() on change
```

Each control calls `updateAll()` when it changes. That function runs `renderPreview()` to update the visual and `updatePrompt()` to rebuild the prompt text, so both are refreshed from the same values.